Retries, error handling, timeouts, connection management and streaming are things a developer calling the Claude API can get ready-made. The same holds for type-safe requests and responses, and for the authentication, `anthropic-version` and `content-type` headers that direct HTTP requests must set themselves. All of this comes with the official client SDKs from Anthropic. With a Developer API key scoped to the organization, the caller still passes `anthropic-workspace-id`, even through an SDK.